**Credentials the self-hosted Agent Proxy doesn't send to Anthropic**

Claude Code's self-hosted Agent Proxy doesn't send Anthropic the credentials of its own cloud identity. It also withholds a secret from the secrets file, or a Google Cloud ID token it creates, when the entry's `allowed_hosts` includes no Anthropic host. The exception: a service may repeat one, or a call using the proxy's cloud identity may return one, in a response to the session. What the session reads can reach Anthropic, such as in its transcript.